While reviewing a colleague's Terraform module, a site reliability engineer named Oluwaseun pauses at a comment asking how to identify the parent channel when a Claude setting in Slack is traced to one. He wants to confirm the field name before approving.

The module reads the `anthropic_beta_claude_tag_slack_workspaces` data source from the Anthropic Terraform provider, which is beta pre-release software. Its `items.sources` object records the settings level each setting comes from, and one of those levels is `slack_parent_channel`. Under `items.sources.environment_id`, `items.sources.guest_policy` and `items.sources.instructions`, that level has a single read-only string field, `slack_channel_id`. The value is the parent channel's identifier and starts with `slch_`.

The field name carries no "parent" prefix, so the enclosing attribute is what marks it as the parent's. For the environment Claude's sessions run in, the path is `items.sources.environment_id.slack_parent_channel.slack_channel_id`. Being read-only, it can be referenced in the module but not assigned.